A university department on a Claude Enterprise plan finds that staff try another model for one hard task and then stay on it for months, because Claude remembers each user's last selection. The administrator has been changing the default from time to time just to reset everyone.

The setting Always start with the default model and effort level replaces that workaround. Every new conversation then begins on the organization's default model at the default effort level, whichever model the person used last. To enable it in Organization settings > Models:

1. Under Default model, select "Choose a specific model" and pick a model.
2. Turn on Always start with the default model and effort level.
3. Click "Save."

The first step matters, because the switch isn't available with Anthropic's recommended default.